**Getting an alert into the session that is already working on the problem**

Marisol, a site reliability engineer, has spent the morning in one Claude Code session tracing a memory leak. She expects another monitoring alert this afternoon. Her current workaround is asking Claude every so often to go and check for new alerts, and she has no wish to start a separate session for each one.

A Claude Code channel delivers the alert where she wants it. Channels, in research preview, are MCP servers that push events into a running session. Some integrations spawn a fresh cloud session, and others wait to be polled. A channel does neither: the event arrives in the Claude Code session that Marisol already has open.

That session has to stay open, since channel events only arrive while it is running.